With `model` set, the Claude Rate Limits API organization endpoint returns just the rate limit entry whose group contains that model. The value may be any model ID or alias. Every model that the organization has access to resolves to its group, and a string that fits no group gets a 404 error. This Python SDK call, made with Admin API credentials, looks up Claude Opus 5.6:

```python
import anthropic

client = anthropic.Anthropic()

rate_limits = client.organization.rate_limits.list(model="claude-opus-5-6")
```